The `nav-tieout` skill, part of the statement-auditor plugin in Anthropic's anthropics/financial-services repository, produces three things after testing a limited partner (LP) statement against the fund's net asset value (NAV) pack: a pass/fail for each line, the recomputed values alongside the statement values, and a list of flags. It also sets a limit on what Claude may do: "Do not edit the statement — the publisher acts on the flags after review."